**Is the `body` option a good way to tack one extra field onto `messages.create`?**

*My plan is to keep the typed parameters clean and slip an undocumented field in through the request options. Reviewing before I ship.*

Change the plan. In the Anthropic TypeScript SDK, the `body` request option is a full replacement for the request body, not an addition to it. Used on `client.messages.create()`, it drops `model` and `messages`.

Put the extra field among the regular parameters and silence the type error there:

```typescript
const message = await client.messages.create({
  max_tokens: 1024,
  messages: [{ role: "user", content: "Hello, Claude" }],
  model: "claude-opus-5-6",
  // @ts-expect-error baz is not yet public
  baz: "undocumented option"
});
```

The `body` option is meant for calls where the SDK would silently discard extra parameters: `DELETE` requests and methods with no query or body parameters of their own.